**`Showing last-known usage` in Claude Code**

`Showing last-known usage` is a note that `/usage` can display when its request for your plan limits fails. It means the usage bars on screen were saved on this machine within the past 60 minutes. The most common cause of a failed request is rate limiting on the usage endpoint. In any such failure, Claude Code shows a note about the problem plus whatever usage bars it already has, and pressing `r` retries the request.